Marketers who want a personalized, on-brand website or email campaign can, by Adobe's account, take an idea from Anthropic's Claude Design and get it ready to deliver to customers with Adobe Experience Manager and Adobe Journey Optimizer. For social posts, presentations, flyers and similar pieces, Adobe describes another route: begin the concept in Claude and finish it in Adobe Express. The link Adobe names for that route is the Adobe for creativity connector.